The new marketing hire at a chain of dental clinics has inherited a long list of questions. Are phone bookings being counted? Is each branch advertised in its own area? How much tracking disappears when visitors decline cookies? He wants to know whether one tool reaches all of this before he installs anything.

The listing for Google Ads and Meta Ads Skills by PaidSync.ai, a Claude marketplace plugin, names the topics it covers: wasted spend, search terms and negatives, account audits, budget pacing, ad copy, conversion tracking, a full Search campaign build, call and offline conversions, cookie consent loss, location campaigns and agency weekly checks. His phone question falls under call and offline conversions, his branch question under location campaigns, and his cookie question under cookie consent loss. The listing describes the skills as free and says they can run on his exported files.